Before writing any code, the developer of a ski resort's staff lifecycle service wants a map of which calls touch people in Claude Enterprise (claude.ai) and what each one demands of the key.

The Admin API keeps member operations under `/v1/organizations/users`. Each needs an Enterprise Admin API key with the matching scope, meaning a permission on the key:

- `GET /v1/organizations/users` lists members (`read:members`).
- `GET /v1/organizations/users/{user_id}` fetches one member (`read:members`).
- `POST /v1/organizations/users/{user_id}` changes a role (`write:members`, plus `write:rbac_groups` when the new role is `managed`).
- `DELETE /v1/organizations/users/{user_id}` removes a member (`write:members`).
- `POST /v1/organizations/users/{user_id}/sign_out` signs a member out everywhere (`write:members`). This endpoint is in beta.

The service's reporting job only reads, so `read:members` covers it. The job that moves lift supervisors to `managed` needs both write scopes.